**Claude in Chrome tools provided by apps that run Claude Code**

Claude in Chrome tools can be provided by an app that runs Claude Code, and the Claude desktop app's Code tab is one example. Claude Code 2.1.321, released November 9, 2026, changed the tools supplied this way to follow the organization's Claude in Chrome policy. The Code tab's Claude in Chrome tools therefore came under that policy with this release.